Halfway through a long support conversation, a helpdesk team ships an update: their `create_ticket` tool now takes a priority field. The developer considers inventing `create_ticket_v2`, and also worries about what her retry logic will do if it sends the update twice.

Neither concern needs a workaround under the Claude API beta `inline-tools-2026-09-15`. A `tool_addition` block by value, which carries a full tool definition inside an appended `role: "system"` message, works for a brand-new tool and also for a same-name tool whose description or schema changed. She sends `create_ticket` again under the same name with the new `input_schema`. Because the definition differs, it replaces the tool from that message on. If a retry resends an identical definition, nothing changes, so the resend is safe. The original `tools` array stays as the first request sent it.